**Two layouts for a collector inside your cluster**

An OpenTelemetry collector that shares a cluster with the Claude apps gateway cannot be listed by a plain `http://` address on another host, because telemetry destinations must use HTTPS. Giving the collector an HTTPS endpoint at an internal address of its own satisfies the rule. Alternatively, deploy the collector as a sidecar, so the gateway reaches it over loopback. The sidecar layout works only when the gateway's environment contains `CLAUDE_GATEWAY_ALLOW_LOOPBACK=1`. In both layouts the collector's URL goes under `telemetry.forward_to` in `gateway.yaml`.